Stable status and zero data retention (ZDR) eligibility both apply to streaming thinking summaries on Claude Platform. The feature streams a summary of Claude's thinking ahead of the answer when a request sets `display` to `"summarized"` in the `thinking` parameter. Its ZDR eligibility carries one exception, which is that restrictions apply to Covered Models.